The founder of a boutique M&A advisory once opened a deck in front of a client and saw "[Insert data here]" still sitting in a corner of one slide. He now asks how a template fill confirms that nothing was left blank or half finished.

In Anthropic's anthropics/financial-services repository, the pitch-deck skill fills investment banking PowerPoint templates and ends with a Final Quality Checklist. Its Content Mapping part has Claude confirm four points before delivery. Every template section is populated with appropriate data. No `[bracket]` placeholder text remains. All source citations are included in footnotes. Footnote numbers (¹²³) have corresponding Notes entries, meaning numbered items on the footnote's `Notes:` line.

The leftover prompt he remembers is bracket placeholder text, which the skill also lists among its common failures. The remedy given there is to search for and replace all placeholders.